**Q: How does the Claude Agent SDK's S3 example lay out a transcript? One object per session, I'd guess?**

A transcript is spread over several part files. The object-store reference adapter, which uses S3 as its example backend, writes a part file for every `append()` call. To rebuild the transcript, `load()` lists those parts, sorts them, and concatenates them.

The TypeScript version is in `examples/session-stores/s3` in `anthropics/claude-agent-sdk-typescript`, and the Python version is `s3_session_store.py` under `examples/session_stores/` in `anthropics/claude-agent-sdk-python`. It implements `SessionStore`, the interface the SDK uses to mirror session transcripts to external storage. Since it is an example and not a published package, copy it into your project and adapt it to your object store.